**Q: I assume Claude inside Linear only sees the one ticket I point it at. Is that right?**

That is narrower than what Linear's Claude Marketplace listing describes. Linear is a product development system for engineering, product, and design teams, and the listing says that with Claude in Linear Agent, teams can build using context from four places: their issues, their projects, their documents, and their connected tools. Issues are one of those inputs, but project information, written documents, and the tools a team has connected are named alongside them. The same listing says that answers to questions about ongoing work are grounded in the team's workspace.